`scripts/deploy_managed_agent.sh` in Anthropic's commerce-agents repository resolves a Managed Agents manifest through `commerce_common.manifest` and posts it. By default it performs a dry run, so this command only prints the `/v1/agents` body for the shopping agent:

```bash
scripts/deploy_managed_agent.sh shopping-agent/managed-agents/shopping-agent
```

With `ANTHROPIC_API_KEY` and `STOREFRONT_MCP_URL=https://<YOUR_HOST>/mcp` exported, adding the `--live` flag makes the deploy real: the script uploads the five skills, creates the agent and prints the agent's id.